**How members learn their deadline for moving into Claude Enterprise**

Someone with a personal Claude account under a work email can find the date by which they must migrate in their email inbox and inside the Claude product itself. Both carry the deadline reminder for members affected by a Claude Enterprise domain claim, the step that brings a company's email domain into its organization. Admins can mention this reminder in the notice they send before initiating the claim, so members know to expect it.